The **Beta token** on a Claude Enterprise MCP tunnel's page stays as it is during an upgrade when the tunnel runs release 3.0.0 or later. Rotating it disconnects the tunnel clients that use it, so an upgrade isn't a reason to rotate. Checking for this token is the last of four points to review before migrating a tunnel that dates from the research preview.